**`McpServerStatusConfig` (Python Agent SDK)**

`McpServerStatusConfig` describes an MCP server's configuration as `ClaudeSDKClient.get_mcp_status()` reports it in the Python Agent SDK. The union covers the stdio, SSE, HTTP and SDK variants and adds `McpClaudeAIProxyServerConfig`, an output-only variant for servers proxied through claude.ai. That extra variant has three fields: `type` (`"claudeai-proxy"`), `url` (`str`) and `id` (`str`).

```python
McpServerStatusConfig = (
    McpStdioServerConfig
    | McpSSEServerConfig
    | McpHttpServerConfig
    | McpSdkServerConfigStatus
    | McpClaudeAIProxyServerConfig
)
```